The database rows are ready, but the developer of a car-rental analytics tool is unsure how to get them back into the script that Claude left waiting for them.

In programmatic tool calling (Claude's code calling your tools from a code execution container, version `code_execution_20260120` or later), the answer travels as a `user` message. It carries a `tool_result` block whose `tool_use_id` repeats the `id` of the pending `tool_use` block, and whose `content` holds the data, here as a JSON-encoded string:

```json
{
  "role": "user",
  "content": [
    {
      "type": "tool_result",
      "tool_use_id": "toolu_abc123",
      "content": "[{\"customer_id\": \"C1\", \"revenue\": 45000, \"orders\": 23}]"
    }
  ]
}
```

The Claude API hands that content to the running code, which resumes. The message may contain only `tool_result` blocks, each with a string or `text` blocks as content. The continuation request, to `claude-opus-5-6` for example, must also send the full history, the paused response's `container` ID and the same `tools` array.